Eight hex characters are short and easy to paste, so a translation agency's operations engineer uses them as the allowlist of trusted signing keys in a verifier's config file.

Those characters are the `key_hash` from the Access Transparency transparency log (beta), read through the Claude Platform Compliance API. A `key_hash` is a selector that pairs a key with a signature line on a checkpoint, the log's signed statement. It is not an identity. It consists of the first 4 bytes of `fingerprint`, the SHA-256 over the DER `SubjectPublicKeyInfo`, which is the rule of the ECDSA note-verifier encoding.

Because only key bytes go into it, the value stays the same whatever the origin. It differs in this from the name-dependent key ID that the base signed-note format defines for Ed25519 keys. The allowlist should hold the full 64-digit `fingerprint`, checked against Anthropic's published key fingerprints.